A status check for a coworking-space booking bot is meant to print a short sample from a Claude API list, yet its log runs on for screens. The developer had added `--limit` to an Anthropic CLI (`ant`) list command and assumed it would stop the output at that number.

The flag did something else. In `ant`, `--limit` only sets the server page size, meaning how many entries arrive per page. List endpoints paginate automatically, so the CLI keeps fetching further pages whatever their size.

The flag that caps the total number of results is `--max-items N`. To see at most three models, he runs:

```sh
ant models list --max-items 3
```

He keeps `--limit` only for cases where he wants to change the page size itself.